**Claude Code extension panel and `claude` command in a dev container**

VS Code offers two ways to use Claude Code once it is connected to a dev container, the isolated Docker environment defined for a project. One is the Claude Code extension panel. The other is the integrated terminal, where you run:

```
claude
```

Both execute inside the container, not on the host machine. They also share a single `~/.claude` configuration, so the panel and the terminal command do not keep separate configurations.